The code for a campground's reservation helper is written, yet nobody has sent a request. Its developer doesn't know what to ask the cloud administrator for and wants to send one message instead of five.

Calling Claude Models on Google Cloud (Anthropic managed), the Claude API reached through a Google Cloud project, depends on three groups of things:

- **The project:** an active subscription, plus an Anthropic organization whose setup is complete.
- **The identity that makes the calls:** the `roles/claude.user` role granted on the project, and Application Default Credentials for that same identity.
- **Two values:** the project ID and the workspace ID, which starts with `wrkspc_`.

`roles/claude.user` is the predefined IAM role that adds sending messages and counting tokens to read access. The read-only `roles/claude.viewer` doesn't cover sending messages. For local development, the gcloud CLI must be installed as well.